**Q: What happens in the Claude Cookbook calculator example if someone asks Claude to divide by zero, or the expression is garbage? Does the script crash?**

Those cases don't crash it. In the Python recipe "Using a calculator tool with Claude" (Claude Cookbook, April 3, 2024), the `calculate` function wraps its evaluation in a `try` block and catches five exceptions: `SyntaxError`, `ZeroDivisionError`, `NameError`, `TypeError` and `OverflowError`.

```python
try:
    result = eval(expression)  # demonstration only
    return str(result)
except (SyntaxError, ZeroDivisionError, NameError, TypeError, OverflowError):
    return "Error: Invalid expression"
```

Rather than raising, the function returns the string "Error: Invalid expression". That string becomes the tool result, the output that the application sends back to Claude. The recipe calls `eval` bad practice and advises a safer alternative in production, such as `ast.literal_eval` or a math parser.